Looking up numbers and carrier connections in Zoom Phone uses APIs such as List phone numbers and Get a phone number; List ported numbers and Get ported numbers details; List peering phone numbers and List carrier peering phone numbers; and List BYOC SIP trunks and List SIP groups. In the partner-built Zoom plugin's Classic OAuth Scopes reference (anthropics/knowledge-work-plugins), the classic OAuth scope associated with these calls is `phone:read:admin`.